**Q: I'm writing the branching logic after my stdio client, which supports both modern and legacy MCP versions, sends `server/discover`. How many cases do I have to handle?**

Three, according to MCP specification 2026-07-28:

1. **A `DiscoverResult`.** The server is modern, meaning it uses per-request metadata. Choose a mutually supported version from `supportedVersions` and carry on.
2. **A recognized modern JSON-RPC error**, such as `UnsupportedProtocolVersionError`. The server is modern but doesn't support the version you requested. Use one from its advertised `supported` list, and do not fall back to `initialize`.
3. **Any other error, or no response within a reasonable timeout.** The server is legacy, so fall back to the `initialize` handshake.

The third case must stay broad. It MUST NOT depend on a single error code.